During an on-call shift, a gateway operator sees one failed Claude Code request appear three times in the log: the original, an identical copy, and a shorter version. She suspects a bug in her load balancer.

Claude Code can send this sequence itself. If it doesn't recognize the error body of a `400` or `422` from an LLM gateway, the proxy in front of the model provider, and the request carried `thinking` or `redacted_thinking` blocks from earlier turns, it can retry twice:

1. The same body again, in case the error was transient.
2. The same body without those blocks, sent only if the first retry draws another `400` or `422` that Claude Code doesn't recognize.

The second retry tests whether the gateway rewrote the upstream's error body for a rejected thinking signature. If her gateway rewrites error bodies, forwarding them unmodified lets Claude Code recognize the error.